**Q: So even an obscure startup ends up with some kind of logo in the S&P Global funding digest?**

Yes, the Tier 2 fallback gives 100% coverage. In the funding-digest skill (S&P Global plugin, anthropics/financial-services repository), a company not found in the `simple-icons` package goes to `generateInitialLogo`. That function uses `sharp` to render a 128×128 PNG of a gray (`BDBDBD`) circle with the company's uppercase first initial in bold white text, consistent with the slide's monochrome palette.

```javascript
async function generateInitialLogo(companyName, outputPath) {
    const initial = companyName.charAt(0).toUpperCase();
    const svg = `
    <svg width="128" height="128" xmlns="http://www.w3.org/2000/svg">
        <circle cx="64" cy="64" r="64" fill="#BDBDBD"/>
        <text x="64" y="64" font-family="Arial, Helvetica, sans-serif"
              font-size="56" font-weight="bold" fill="#FFFFFF"
              text-anchor="middle" dominant-baseline="central">${initial}</text>
    </svg>`;
    await sharp(Buffer.from(svg)).png().toFile(outputPath);
}
```